Step 2 of the month-end-prep skill in Anthropic's small-business plugin fetches two things for the target month. One is the Profit & Loss report: revenue, COGS, gross margin, operating expenses and net income. The other is the register, which each ledger defines differently. In QuickBooks it is the transaction list of every income and expense line. In Xero it is bills, invoices and the bank-transaction queue, with that scope stated in the close packet. In Zoho Books it is invoices, expenses and purchase orders, and the P&L comes from an export because the connector has no report endpoint.